**Q: I checked, and fast mode for Claude Opus 5.6 isn't available where our requests run. We're on Claude Opus 5.5 with `speed: "fast"` today. What are my choices?**

You have two, and they're the same for teams coming from Claude Opus 5. One is to use Claude Opus 5.5 for those requests. The other is to move them to Claude Opus 5.6 at standard speed.

What you can't do is change only the model ID, because `speed: "fast"` returns an error on Claude Opus 5.6 wherever fast mode isn't available for the request. For the standard-speed route on the Messages API, remove `speed`, plus the `fast-mode-2026-02-01` beta header if you send it. In Claude Managed Agents, remove `speed` from the agent's `model` object.